**`/terminal-setup` and `/model` updates in Claude Code on September 10, 2025**

`/terminal-setup` gained support for the WezTerm terminal in Claude Code 1.0.110, released September 10, 2025. `/model` changed in the next version, 1.0.111, which carried the same date: it began validating the model names provided to it. Both are slash commands typed inside Claude Code.

```
/terminal-setup
/model
```